**I spelled `/schedule` correctly and Claude Code still says "Unknown command". My teammate has it. How is that possible?**

A typo such as `/hepl` is only one of three usual causes. A command can also exist yet be unavailable in your session because you don't meet a requirement, such as platform, plan, or authentication method. `/schedule`, `/web-setup`, and `/auto-mode-setup` are commands where this can happen, so compare those things with your teammate's setup. The third cause is a command that comes from a plugin or MCP server that isn't installed or connected in this session.

Organization policy can look different: some commands reply with a message of their own when policy turns them off, for example `Cloud sessions are disabled by your organization's policy`.